**We're about to migrate our app to a newer Claude model and want the eval to confirm a small gain. My pilot scores wobble between repeats, though. Does that matter?**

It matters enough to check before you pay for the full run. That wobble is the pilot's *noise floor*: how much scores move when nothing about the app has changed. Write it down next to the size of the change you hope to see.

Suppose, as an illustration, that you expect a gain of 2 points while identical pilot repeats differ by 6. A real gain of that size would be hard to tell apart from chance. If you expect 15 points against the same noise, the eval has room to show it. The comparison uses the pilot data you already have.